Two second-grade teachers disagree about planning a unit on communities. One wants to let an AI write the whole thing and teach it as delivered. The other refuses to use AI at all. They share the unit, so they need a common approach.

Claude Academy's AI Fluency for K-12 Educators course points to a position between theirs. It teaches that the most effective applications of generative AI (AI that creates new text, images or code) combine human and AI strengths. Humans supply what AI can't: critical thinking, judgment, creativity and ethical oversight. In practice, the pair could ask Claude for draft activities and then do the human part themselves. They would question whether each activity teaches the intended idea, judge what suits their own students, add their original touches, and decide whether the content treats families and neighborhoods fairly.